# How to take part in the MCP SDK Working Group as an SDK maintainer

These steps are for someone who maintains one of the official Model Context Protocol (MCP) SDKs and wants to join the cross-language work of the SDK Working Group (WG). That group coordinates how new protocol versions are implemented across languages, governs the SDK Tiering System, and sets out shared design patterns, all to keep the official SDKs consistent, conformant, and current with the specification.

1. **Check how your membership is recorded.** A maintainer of any official SDK is a WG Member by default. Membership follows MAINTAINERS.md in the modelcontextprotocol/modelcontextprotocol repository and the matching roles in modelcontextprotocol/access. Approval of a WG Member rests with WG Member sponsors.

2. **Follow the two communication channels.** The group talks in the `#general-sdk-dev` Discord channel and in the SDK Working Group category of GitHub Discussions on modelcontextprotocol/modelcontextprotocol.

3. **Attend the working session.** It is held biweekly and lasts 45 minutes. Its purposes are release coordination, tier reviews, and cross-SDK design.

4. **Help shape design guidance.** The group recommends common patterns for error handling, deprecation, versioning, extension packaging, and API surface. A piece of guidance is settled by WG consensus.

5. **Treat the guidance as advice in your own SDK.** Cross-SDK design guidance is advisory to per-SDK maintainers rather than binding. When a recommended error-handling pattern meets the conventions of your language, keep both of the group's aims in view: developers should find the experience coherent across SDKs, and each SDK should stay idiomatic to its language.